The warehouse inventory chatbot started with one lookup function and a short loop. It now has many functions, and the developer maintains hand-written code that picks the right one, wraps each result in the proper format and appends messages to the history.

For most tool use implementations on Claude Platform, the tool runner is the recommended choice. When a Claude Messages API response has `stop_reason: "tool_use"`, Claude is calling a tool that the application needs to run, and the result has to go back to Claude. Handling that manually means finding each `tool_use` block, executing it and building the follow-up message. The tool runner automatically handles three jobs: tool execution, result formatting and conversation management. Those are the three things that the chatbot's home-made loop does, so the tool runner fits in its place.